# Code review: adding BM25 to a Python RAG pipeline

**Change under review.** A retrieval-augmented generation (RAG) pipeline gains a BM25 (Best Match 25) lexical search, modeled on the Claude Academy course "Building with the Claude API". The author also proposes removing the existing semantic search.

```python
chunks = chunk_by_section(text)

store = BM25Index()
for chunk in chunks:
    store.add_document({"content": chunk})

results = store.search("What happened with INC-2023-Q4-011?", 3)

for doc in results:
    print(doc["content"][:200])
```

**Comment 1: the setup is correct.** The text is chunked by section, each chunk goes into the `BM25Index` through `add_document` as a dictionary with a `"content"` key, and the store is then searched with the question and the argument `3`.

**Comment 2: the result loop needs a fix.** `store.search` returns pairs made of a document and a distance, so each item has to be unpacked before `doc["content"]` can be read:

```python
for doc, distance in results:
    print(distance, "\n", doc["content"][:200], "\n----\n")
```

**Comment 3: keep semantic search.** The two methods do different jobs. Lexical search is classic text search that finds exact term matches. Semantic search relies on embeddings and a vector database to find conceptually related content, and it understands context and meaning. Because these strengths complement each other, a system with both handles conceptual queries as well as specific lookups.

**Requested design.** Give the user's question to both searches in parallel, then merge the two result sets. This hybrid arrangement combines the approaches for better accuracy.